**Q: I heard Zendesk's long-term goal is for AI to take over every service request with no people involved. Is that what it's aiming for?**

No, people remain part of the plan. According to Anthropic's Zendesk case study, Zendesk calls its long-term goal an Autonomous Service Workforce. In that goal, AI handles 80% or more of customer and employee requests, and people handle the rest with help from AI. Zendesk had already built custom agents on Claude, which customers create for business-specific service work. As its next step, it planned to offer more specialized agents built for specific industries and types of work.